`zoom_rooms:update:location` is a Zoom granular OAuth scope shared by two Zoom Rooms endpoints, "Change the assigned parent location" and "Update Zoom Room location profile". Reading uses other scopes: `zoom_rooms:read:location` for "Get Zoom Room location profile" and `zoom_rooms:read:list_locations` for "List Zoom Room locations". The Zoom plugin's scopes reference gives all three with an `:admin` or `:master` suffix, as in `zoom_rooms:update:location:admin`.